**I'm building one release tool for every plugin we have. Which of them can it actually publish new versions to?**

Through the Plugins API, only organization-owned plugins in a `manual` marketplace. If such a plugin is not pinned, members can lose it after the upload because of content scanning.

A member-owned plugin in a `manual` marketplace is out of reach: the API cannot upload to it, and its owner stores new versions in claude.ai.

For a plugin in a marketplace synchronized from Git, change the files in the repository, and the next synchronization stores the new version. Your tool cannot start that synchronization through the API. Someone who manages the marketplace can start one in claude.ai.